Checking whether the balances TRES Finance pulled for a newly onboarded entity match on-chain sources is the job of the third step in the onboarding flow of the TRES Finance plugin for Claude Code. The check sets TRES balances beside DeBank's for EVM wallets, and the output is a discrepancy report that Claude and the user go through together. When the entity has no EVM wallets, the user may skip this step. The `tres-onboarding` skill hands this work to `tres-asset-balance-validation`.